The Claude Content Checker is a free tool that checks whether a file contains a Content Credential issued by Claude. A Content Credential is signed provenance metadata, following the C2PA open standard, that is attached when Claude generates a supported file type such as a PNG or JPEG. Finding one indicates that the file may have been generated or processed by Claude. Text watermark detection is separate and is in private preview.